# Questions and Answers: Loading Agent Skills Content into Context

**What should I know before adding Agent Skills support to my agent or development tool?**

You should be familiar with the Agent Skills specification. It defines the format of the `SKILL.md` file, the frontmatter fields and the directory conventions.

**Is loading content the whole job?**

No, it is one stage of a longer lifecycle. Before it, the agent discovers skills and tells the model about them. After it, the agent keeps the loaded content effective over time.

**When does the model see a skill's full instructions?**

It sees them on activation. Agent Skills uses progressive disclosure, a three-tier loading strategy, and the instructions are tier 2. The model starts with only a catalog of skill names and descriptions. Once it decides that a skill is relevant, the full `SKILL.md` body is loaded.

**How large should that body be?**

Under 5000 tokens is the recommendation.

**Do a skill's scripts load along with its instructions?**

They do not. Scripts, references and assets are resources, which make up tier 3. They are loaded when the instructions reference them.

**If a skill has several supporting files, are they loaded together?**

The model loads them individually, as needed. For a skill with many reference files, only the ones needed in that conversation have to enter context.

**What do resources cost in tokens?**

There is no fixed figure. The token cost of tier 3 varies.